When a day's figures were computed and how fresh the underlying data was are separate questions, and the claude-for-manufacturing pulse day record answers each with its own zoned timestamp. The newest refresh of the source data behind the figures is stored in `data_as_of`, which may be null in one case only: no source could be read. The moment of computation is stored in `run_timestamp`. The contract requires both fields.

```yaml
run_timestamp: 2026-09-01T04:10:00-04:00
data_as_of: 2026-09-01T03:52:00-04:00
```